**Q: How do I tag all the Anthropic SDK calls from one chat so that I can group them in my traces?**

Pass the `conversation_id` option. Its value appears as `gen_ai.conversation.id` on every SDK OpenTelemetry span for a request, including `anthropic.messages.create`, `anthropic.messages.count_tokens`, and `anthropic.messages.batches.<method>`. The name differs in some languages:

- TypeScript, Java, PHP: `conversationId`
- C#: `ConversationId`
- Go: `option.WithOpenTelemetryConversationID()`

Without the option, `gen_ai.conversation.id` falls back to the ID of the session thread that the span belongs to. Spans that have no thread don't get the attribute at all, so for requests outside a session thread you need the option to group them by this attribute.